**Six executors that share one advisor list**

`claude-opus-5-6`, `claude-sonnet-5-6`, `claude-opus-5-5`, `claude-opus-5`, `claude-fable-5` and `claude-mythos-5` have a common set of advisors in the Claude API advisor tool (beta). As executors they are the request's top-level `model`; the advisor is the guiding model in the tool definition. All six accept `claude-mythos-5-2`, `claude-fable-5-2`, `claude-mythos-5-1`, `claude-fable-5-1`, `claude-mythos-5`, `claude-fable-5`, `claude-opus-5-6`, `claude-opus-5-5` or `claude-opus-5`. A `claude-sonnet-5-6` executor has one extra option, `claude-sonnet-5-6` itself. The definition below pairs with any of the six:

```json
{
  "type": "advisor_20260301",
  "name": "advisor",
  "model": "claude-opus-5-5"
}
```